A publishing house's nightly audit flags a Claude plugin that editors use daily. The security engineer wants it out of their hands while she reads the files, but she may well give it back afterward.

With the Plugins API, available to Claude Enterprise organizations only, there are two options for taking a plugin away from members during a review. One is reversible and applies to organization-owned plugins. The other is permanent.

Ownership therefore comes first. The plugin object's `owner` field is `{"type": "organization"}` for an organization-owned plugin, and `{"type": "user", "user_id": "user_..."}` for one in a member's personal marketplace. She can read it with `GET /v1/organizations/plugins/{plugin_id}`. If the editors' plugin is organization-owned, the reversible option suits her, since the review might clear it. The permanent option cannot be undone once the review ends.